A freelance developer is asked to connect a client's sales tool to Zoom's outbound calling lists. Before writing any code, she wants one place that shows every available operation, and she wants to know that it matches what Zoom itself publishes.

The Zoom plugin, a partner-built Claude plugin in the GitHub repository anthropics/knowledge-work-plugins, has such a file. Its rest-api skill includes `references/auto-dialer.md`, at this path:

```
partner-built/zoom-plugin/skills/rest-api/references/auto-dialer.md
```

The file describes itself as the authoritative endpoint inventory for the Zoom Auto Dialer API. An endpoint inventory lists each operation with its HTTP method, path, summary and operation ID. The file mirrors the official Zoom API Hub OpenAPI document for the Auto Dialer product area, so she can use it to learn which calls exist for call history, call lists and prospects.